**Walking a Claude response for file ids**

Q: I loop over the response blocks in Java, but I can't see where the id of a generated file is hiding. How deep do I have to go?

A: Three levels down. In the Claude API Java SDK, generated files are a non-beta feature, and you reach them in this order: call `bashCodeExecutionToolResult()` on the block, call `content().bashCodeExecutionResultBlock()` on that result, then call `.content()`. Each item in that last content has a `.fileId()`.

```java
block.bashCodeExecutionToolResult()        // gives r
r.content().bashCodeExecutionResultBlock() // then .content()
// each item: .fileId()
```

Don't stop at the bash variant. Your loop should check `block.codeExecutionToolResult()` too.